# Questions and Answers: Choosing and Testing XML Tags for Claude

These answers are for developers on Claude Platform who label the parts of a prompt with XML tags, meaning names in angle brackets such as `<instructions>`.

**Where do the tags go in my app?**
Tags are plain text. You type them right into the prompt in your app's code, alongside the words of the prompt.

**Which tag names should I use?**
You choose them yourself, because there is no official list. What matters is that the name tells Claude what is inside. Suppose a school's app asks Claude for feedback on a student's essay and also includes a sample essay written by the teacher. Names such as `<student_essay>` and `<teacher_sample_essay>` say which essay is which.

**I sent my prompt with tags and without them, and Claude confused nothing either time. What next?**
Try a prompt whose parts are easier to mix up. Two versions of one document, such as an old and a new returns policy, are an example of such parts.

**The tagged prompt gave a better reply. Is that enough evidence?**
It is only a start, since Claude's replies vary. Testing the prompt many times calls for an eval, a test that measures Claude's replies against goals you set. Claude Academy's Introduction to evals course explains how.

| Your situation | What to do |
|---|---|
| Unsure what to call a tag | Name it for its contents |
| No mix-ups with or without tags | Test parts that are easier to confuse |
| Only one comparison so far | Use an eval |